**The stop reason for an exceeded context window in PHP**

PHP developers who handle stop reasons from Anthropic's API got a new value on 2026-07-23, one named for the case where the model's context window is exceeded. It came with version 0.39.0 of the Anthropic PHP SDK. Spelled exactly, in lowercase with underscores, the stop reason is `model_context_window_exceeded`.